**Q: Could someone show me a complete Python snippet where a Claude Agent SDK agent passes a question to a subagent? I have `financial-analyst.md` in `.claude/agents/` but don't know how to wire up the client.**

Open a `ClaudeSDKClient` with the Agent tool allowed, send the query, and collect the streamed messages. This pattern comes from the Claude Cookbook's chief of staff example and runs in a notebook or inside an async function:

```python
from claude_agent_sdk import ClaudeAgentOptions, ClaudeSDKClient

MODEL = "claude-opus-5-5"
messages = []

async with ClaudeSDKClient(
    options=ClaudeAgentOptions(
        model=MODEL,
        allowed_tools=["Agent"],
        system_prompt="Delegate financial questions to the financial-analyst subagent. Do not try to answer these questions yourself.",
        cwd="chief_of_staff_agent",
        setting_sources=["project", "local"],
    )
) as agent:
    await agent.query("Should we hire 5 engineers? Analyze the financial impact.")
    async for msg in agent.receive_response():
        messages.append(msg)
```

Here `allowed_tools=["Agent"]` enables delegation, the system prompt says when to delegate, and `cwd` names the project directory that holds `.claude/agents/`.